**Paying only for unfinished subtasks after an interruption**

Imagine a fan-out of dozens of subagents stopped partway through. Running all of them again would repeat costly work, so Anthropic's Python orchestration mode example for the Claude API makes the fan-out idempotent. Completed results are kept in a local JSON file under the SHA-256 hash of the prompt that produced them. On the next run, a prompt with a recorded result returns it and no subagent is dispatched, while subtasks that never completed are computed. This mechanism is the content-addressed journal.